Denying network access by default, then reopening package registries, the agent's MCP servers and one API host, takes four fields in a Claude Managed Agents environment. One field selects the policy and the other three opt in. Any of those three may be dropped, and a dropped boolean flag remains `false`, leaving that kind of access closed. All four are written inside the `networking` block, whose `type` is `limited`:

```json
"networking": {
  "type": "limited",
  "allow_package_managers": true,
  "allow_mcp_servers": true,
  "allowed_hosts": ["api.example.com"]
}
```